A score of 90.5% on 14 held-out customer support tickets, versus 78.6% for the original Opus 4.8 setup at default (high) effort, came at about one fifth the cost in an Anthropic test. The winning configuration was Sonnet 5 at low effort, costing 1 cent per ticket. Its train accuracy had dropped to 88.9% until routing rules and a refund-cap cross-reference were added to the prompt, restoring 98.9%. An earlier step had used Opus 5 at low effort with prompt-audit, giving 98.9% at 2.6 cents per ticket. The search was carried out in Claude Code by `/claude-api hillclimb`.